# Choosing a structured output helper in the Anthropic TypeScript SDK

The Anthropic TypeScript SDK (`@anthropic-ai/sdk`) can parse structured JSON output from Claude. Each of its helpers turns a schema into a JSON schema output format that goes in `output_config.format`, and the parsed result is read from `message.parsed_output`. The right helper depends on how your project already describes its data.

| Your schema is | Helper | Import path | Call |
|---|---|---|---|
| A Zod schema | `zodOutputFormat(zodObject)` | `@anthropic-ai/sdk/helpers/zod` | `client.messages.parse()` |
| A raw JSON schema object | `jsonSchemaOutputFormat(schema, options?)` | `@anthropic-ai/sdk/helpers/json-schema` | `client.messages.parse()` |
| A Standard Schema (Valibot, ArkType and others) | `betaStandardSchemaOutputFormat(schema, options?)` | `@anthropic-ai/sdk/helpers/beta/standard-schema` | `client.beta.messages.parse()` |

**If the project uses Zod,** pick `zodOutputFormat`. It builds the output format from the Zod schema, and Zod then validates and parses the response.

**If the project has plain JSON schema,** pick `jsonSchemaOutputFormat` and declare the schema `as const`:

```ts
const NumbersResponse = {
  type: 'object',
  properties: { primes: { type: 'array', items: { type: 'number' } } },
  required: ['primes'],
} as const;
```

Pass `output_config: { format: jsonSchemaOutputFormat(NumbersResponse) }` to `client.messages.parse()`. The helper has one option, `transform?: boolean`, which decides whether the schema is transformed for Claude compatibility. Its default is `true`.

**If the project uses Valibot, ArkType or another library that implements Standard Schema,** pick `betaStandardSchemaOutputFormat`. Standard Schema support is currently available under the beta namespace, so two things change together: the import path contains `helpers/beta/standard-schema`, and the request goes through `client.beta.messages.parse()` rather than `client.messages.parse()`.